**Token revocation in Zoom OAuth: four cases**

Token revocation, as the partner-built Zoom plugin's token-lifecycle guide (anthropics/knowledge-work-plugins) describes it, covers four situations. When the user re-authorizes the app, all of that user's previous tokens become invalid and new ones are issued. When the user removes the app, all their tokens become invalid and they must re-authorize to grant access again. When the app calls `https://zoom.us/oauth/revoke`, tokens become invalid immediately. When the refresh token reaches the end of its varying lifetime, refreshing is no longer possible and the user must re-authorize.